**My draft says "caching saves $600/month" because our lead told me the Claude API bill is $2,000 and I estimated 30%. Reviewer flagged it. What's wrong?**

The dollar amount is standing where the claim should be. With only a user-reported bill total (or app-side `usage` logs), a savings ceiling is quoted as a percentage of the current bill, and dollars go in a parenthetical of the form "(~ $Y at your reported $X/mo)". Your line becomes: "Caching ceiling: 30% of current bill (~ $600 at your reported $2,000/mo)". The percentage is what you're asserting. The $600 is just arithmetic on a figure someone else supplied. Dollar ranges as the headline, labeled `measured`, are reserved for when usage and cost reports are available.